Clicking, filling forms and rendering JavaScript all require a real browser, and on Claude Platform that need points to the browser use tool. With this client tool, the developer's application operates the browser and passes page text or screenshots back to Claude in tool results. Web fetch, the server tool for retrieving webpages and PDFs, is not a fit for JavaScript-rendered sites because it currently lacks support for them.